A trivia-game server written in TypeScript fails on its first Claude API call after `@anthropic-ai/sdk` is upgraded to 1.0.0. The error is an `AnthropicError`. Digging through the deployment settings, the developer finds `ANTHROPIC_PROFILE` still pointing to a profile that was deleted long ago.

The TypeScript SDK v0 skipped an `ANTHROPIC_PROFILE` that named a missing profile, which is why the stale setting went unnoticed. In v1, when the client's credential lookup reaches that variable and the profile is missing, the first request throws an `AnthropicError`. The lookup gets that far when no credential is passed in code and neither `ANTHROPIC_API_KEY` nor `ANTHROPIC_AUTH_TOKEN` is set.

Calling `loadConfig()` with no argument follows the same credential order as the client and throws the same error. The developer either corrects the profile name or unsets the variable.